The content of an Agent Skill competes for space in Claude's context window, which Skill authors are asked to treat as a public good. Four other things draw on that same space: the system prompt, the conversation history, the metadata (name and description) of other Skills, and the request that the user actually made. Because Claude needs all of these, the instructions in a Skill should be kept concise.